**Tokens or `list_cost`: which figure to add up for a workflow run**

Claude Managed Agents puts no price on a workflow run itself. A run, one execution of the program an agent writes to coordinate other agents, costs what its agents' tokens cost at each model's rates, the same as the session's other tokens. Its model requests also count toward the session's budget. Dynamic workflows are in beta and need the `managed-agents-2026-04-01` header.

A run's usage is found on the session's threads. This Python function gathers the `usage` of each thread that belongs to one run. Its `fetch_page` argument is a function you supply, which lists one page of the session's threads as dictionaries and returns them with the response's `next_page`.

```python
def usages_for_run(fetch_page, run_id):
    found, page = [], None
    while True:
        threads, next_page = fetch_page(page)
        for thread in threads:
            if thread.get("workflow_run_id") != run_id:
                continue
            if thread.get("usage"):  # skip threads with no usage
                found.append(thread["usage"])
        if next_page is None:
            return found
        page = next_page
```

Have `fetch_page` return `None` when `next_page` is `null` or missing. Adding the token counts in the returned objects gives the run's usage. The function has no status filter on purpose: archived threads stay in the list with status `terminated`, which is how a finished run gets counted.

Summing each thread's `list_cost` looks like a shortcut to a money figure, but it has two gaps. The total leaves out session runtime, and every thread's figure was rounded separately before you added it. Label such a sum as partial if you report it.